`tunnel-gateway` (the proxy) and `tunnel-client` are the two images in a Claude Enterprise MCP tunnel release. Anthropic's release workflow signs both of them, and it signs the Helm chart as well. The signatures aren't enforced at deployment, because Helm, Argo CD and Docker don't check them. The operator has to check the signatures before every install and before every upgrade.